`shared/voice-profile.md` is a file in Anthropic's Small Business plugin (GitHub repository anthropics/knowledge-work-plugins) that Claude is told to read before drafting any response to a customer review. The review-reputation skill's response-patterns reference points to it with the relative path `../../../shared/voice-profile.md`. The reference explains that review replies go out under the owner's name, in public and permanently, and concludes: "A guessed voice is worse here than anywhere else in the plugin."